Python and R cells run on a Windows PC without any administrator approval, but three things need it: running Command Prompt scripts inside cells, running git inside cells, and changing folders in PowerShell cells. To enable those, Windows asks once for an administrator's approval on behalf of the Claude Science desktop app, and the request is optional. Access to this standalone app, now closed, ran until December 16, 2026, or until January 8, 2027 for Enterprise.